**Q: Am I right that a Claude Code slash command should check its inputs before doing the real work, rather than just diving in?**

You are. The command-development skill of the plugin-dev plugin (anthropics/claude-plugins-official) says, "Commands should validate inputs and resources before processing." It gives four validation patterns. Argument validation checks that a value the user passed is allowed, such as `dev`, `staging` or `prod`. File existence checks confirm that a file is present before it is processed. Plugin resource validation confirms that the plugin's own script and config are in place. Error handling catches a failed script and has Claude analyze the error output. Each example runs an inline bash check and then tells Claude what to do on success and on failure.